Kenji supports the staff of a design studio and keeps an inventory of the add-ons they use. For the Adobe plugin, he wants the exact names of the tools whose names begin with the word "asset".

The Claude marketplace listing for Adobe for Claude has a Tools list, and fifteen entries in it start with `asset_`:

- `asset_add_file`
- `asset_add_file_check_status`
- `asset_copy_assets`
- `asset_create_folders`
- `asset_finalize_file_upload`
- `asset_get_presigned_urls`
- `asset_initialize_file_upload`
- `asset_inline_preview`
- `asset_invite_collaborators`
- `asset_license_and_download_stock`
- `asset_list_collaborators`
- `asset_migrate_guest_storage`
- `asset_preview_file`
- `asset_search`
- `asset_share_link`

Kenji can copy these names into his inventory as written. They belong to a plugin that brings capabilities from Adobe products, including Acrobat, Photoshop and Stock, directly into a Claude conversation.